**Retrieving a skill with AWS credentials**

A caller who authenticates with an AWS access key ID, a secret access key and a session token retrieves a skill through a SigV4-signed request. The region appears twice, once in the host name and once in the signing string, and a header names the workspace.

```bash
curl https://aws-external-anthropic.$AWS_REGION.api.aws/v1/skills/$SKILL_ID \
    -H 'anthropic-version: 2026-10-21' \
    --aws-sigv4 "aws:amz:$AWS_REGION:aws-external-anthropic" \
    --user "$AWS_ACCESS_KEY_ID:$AWS_SECRET_ACCESS_KEY" \
    -H "x-amz-security-token: $AWS_SESSION_TOKEN" \
    -H "anthropic-workspace-id: $ANTHROPIC_AWS_WORKSPACE_ID"
```

This is the form that the beta Get Skill endpoint takes on Claude Platform on AWS.